After starting an inbox scan and moving to another tab, a user needs some way to learn that the cleanup list is ready or that Claude is waiting for approval. A desktop alert covers both cases, completion and a request for approval. To receive it, open the extension settings for Claude in Chrome and switch on notifications.